**How custom-role model access is determined on Claude Enterprise plans**

Model access on a custom role sits under a ceiling, the organization-level model setting. A role can't grant a Claude model that is disabled at the organization level. When a member has more than one custom role, model access is additive across them, and effort limits take the highest cap any role allows. Haiku models are always available and can't be disabled.